**Client-side fallback coverage, read model by model**

Most teams choose a Claude model first and a platform second. This page follows that order for client-side fallback, the SDK middleware that retries a refused request on another model. Every entry means beta support on the Messages API.

The widest coverage belongs to the Claude API, Claude Models on Google Cloud (Anthropic managed and Google managed), and Microsoft Foundry hosted on Anthropic. These support all twelve models in the table. The three AWS offerings each omit some.

| Model | Amazon Bedrock | Amazon Bedrock (bedrock-runtime) | Claude Platform on AWS |
| --- | --- | --- | --- |
| Claude Fable 5.2 | No | Yes | Yes |
| Claude Fable 5.1 | Yes | Yes | Yes |
| Claude Fable 5 | Yes | Yes | Yes |
| Claude Mythos 5.2 | No | Yes | No |
| Claude Mythos 5.1 | Yes | Yes | No |
| Claude Mythos 5 | Yes | No | No |
| Claude Opus 5.6 | No | Yes | Yes |
| Claude Opus 5.5 | Yes | Yes | Yes |
| Claude Opus 5 | Yes | Yes | Yes |
| Claude Sonnet 5.6 | No | Yes | Yes |
| Claude Sonnet 5.5 | Yes | Yes | Yes |
| Claude Haiku 5.5 | Yes | Yes | Yes |

Six models are covered on all three AWS offerings: Fable 5.1, Fable 5, Opus 5.5, Opus 5, Sonnet 5.5, and Haiku 5.5.

The Mythos family needs the most care. Claude Platform on AWS supports none of it. Within AWS, Mythos 5 is supported only on Amazon Bedrock and Mythos 5.2 only on bedrock-runtime, while Mythos 5.1 is supported on both.

Amazon Bedrock supports eight models and is missing Fable 5.2, Mythos 5.2, Opus 5.6, and Sonnet 5.6. The bedrock-runtime variant supports eleven, and Claude Platform on AWS supports nine.